**I'm writing types for Claude Enterprise Analytics API user-activity records. What should be optional, and what should be nullable?**

Three rules cover it.

Per-product metric objects, such as the Office Agent or Cowork metrics, are present on every record. An organization with no usage of a product gets zero counts, not a `null` object.

Chat and Cowork unified (claude.ai chat with Cowork's features) is the exception. Deployments that don't offer it leave its fields out of the response, so mark those as optional.

Individual fields inside the objects can be `null`, which means the value isn't available. For example, `distinct_skills_used_count` in `chat_metrics` is `null` when you filter user activity by project. Keep that distinct from zero. The Claude Enterprise Analytics API reference shows which fields can be `null`.